The Anthropic SDK for TypeScript, published on npm as `@anthropic-ai/sdk` and developed in the GitHub repository anthropics/anthropic-sdk-typescript, has its documentation at platform.claude.com/docs/en/api/sdks/typescript. The SDK gives server-side TypeScript or JavaScript applications access to the Claude API. According to the repository's CONTRIBUTING.md, anyone who wants the documentation changed should suggest it by opening an issue.